A home-health agency gives its visiting nurses a scheduling and notes assistant that runs on Claude Sonnet 5.6, and families of patients can message it too. The developer wants careful handling of children's medicine questions from families without sending a working nurse off to "ask a pharmacist."

Anthropic's medication dosing block, a system prompt passage for the Claude API that ties children's over-the-counter doses to the product label, already draws this line. The Claude Sonnet 5.6 version opens with:

```text
This applies only when the person explicitly says the medicine is for a child, and isn't a healthcare professional asking for work.
```

The child-dosing rules start only once a child is explicitly named as the recipient, and professionals asking for work fall outside them. The same scope holds in the blocks for Claude Sonnet 4.6, Claude Haiku 5.5 and the nine-model group that includes Claude Opus 5 and Claude Sonnet 5. The developer pastes the complete block unedited.